**Title plus a short description only: what routing accuracy should I expect to hold Claude to?**

Aim for at least 90 percent. That benchmark belongs to prompt efficiency, a ticket routing criterion that assesses how well Claude performs with minimal context. It applies in situations where minimizing token count is crucial.

Test it by measuring routing accuracy while varying how much context Claude receives. You might run the same tickets in full, then trimmed, then reduced to the ticket title and a brief description, and compare the accuracy at each level. The 90 percent goal refers to that leanest version, with just the title and brief description.